An application built on the Claude Agent SDK for TypeScript may need to know which user message caused a given reply, error or burst of thinking progress. Since release 0.3.246, error results and each turn's first assistant message or `stream_event` have been able to carry that link, and release 0.3.260 brought the same link to `thinking_tokens` system messages. The field that holds it is `user_message_uuid`. It is optional in all of these places, so code that reads it should handle its absence.